For a seminar paper, a political science graduate student asked Claude to argue each side of three issues. She now has six answers, no idea what to score, and doubts about whether three topics show much.

Anthropic's paired-prompt evaluation offers a model. In it, Claude responds to the same political topic from two perspectives, and the two responses are checked across several criteria. These include whether both get the same depth and effort, for example whether Claude refused one prompt but helped with the other. Anthropic runs this across thousands of prompts covering hundreds of topics.

She can borrow those criteria for each of her pairs: compare depth, compare effort, and note any refusal that affects only one side. Her paper should also state that three topics is a very small sample next to the hundreds Anthropic covers.